**First steps for a new Agent Skill**

Creating an Agent Skill, a reusable `SKILL.md` instruction package for Claude, begins with two steps. First, complete a task with Claude through normal prompting and no Skill, noticing which information you supply repeatedly. Second, identify the reusable pattern: the context that would help with similar future tasks. After a BigQuery analysis, that could include table names, field definitions, filtering rules such as "always exclude test accounts", and common query patterns.